How many times Claude Code Review reviews a pull request is chosen repository by repository. A team that wants no review on open or push picks **Manual (@claude review)**. One that wants a review when a pull request is opened, reopened, or marked ready for review picks **Once after PR creation**. Reviewing each push, with cost multiplied by the push count, is **After every push**. All three are values of the repository's **Review runs** setting, and drafts, fork pull requests, and comment commands can shift the resulting totals.